An engineering manager at a hotel group has a finished design for a booking-change agent and needs to sequence the build.

Phase 3 of Anthropic's forward deployed engineering (FDE) playbook, "Build, evaluate, and prove it in production," typically runs in five steps:

1. Build a prototype of the agent.
2. Create the evals that define what good looks like.
3. Hillclimb the agent, refining it against those evals.
4. Set up production.
5. Run the agent in production shadow mode alongside the team that does the work today.

The December 7, 2026 article notes that the steps overlap in practice, because the FDE team keeps adding to the evals and hillclimbing through production shadow mode. The team still finds it useful to start them in this order.